**Q: I make a lot of figures for papers and talks. Is there any way to get at BioRender without leaving Claude?**

Yes. BioRender is listed in the Claude marketplace as a connector, and its listing has an "Add to Claude" button. According to that listing, the connector does three things directly from Claude. It searches the BioRender library, it finds your own BioRender files, and it generates new scientific figures. In practice, you could ask Claude to locate a figure you already have in BioRender, look through the library for something relevant to your talk, or produce a new figure, all within the same conversation.